**When to use programmatic tool calling**

Programmatic tool calling, the Claude API feature in which Claude composes tool calls into a script run in the code execution container, suits two situations. The first is a task that chains many tool calls, where standard tool use would add latency and tokens with each round trip. The second is a task with large intermediate results that should be filtered before they reach the context window. In either case it is the better fit than standard tool use.